Effort settings at the lower end of the range still deliver good results on Claude Fable 5. Effort is the control that trades intelligence against latency and cost, and Claude Fable 5 at a lower setting often exceeds what prior models achieved at `xhigh`. The comparison holds often, which is not the same as holding on every task.